A backend engineer at a logistics company, Kenji Huang, maintains an agent that calls Claude many times while it works out a delivery schedule. He has heard that the agent can avoid resending its whole history on every call, and he wants to know what each request must contain.

With message threads on the Claude API, in public beta as of November 2, 2026, the contents depend on the request's position. The first request includes the full conversation, and it starts a thread. Every request after that sends two things: the new messages and the ID of the previous response.

Kenji's code therefore has to keep the ID of each response so that the next call can send it. His requests also need the `thread` parameter and the `message-threads-2026-08-12` beta header. Anthropic says that agent loops like his send smaller requests this way.